One string on the agent holds the system prompt in Claude Managed Agents (beta). A developer porting from the Claude Agent SDK therefore brings together what lived in the `CLAUDE.md` hierarchy and what was passed as `system_prompt` (or `systemPrompt` in TypeScript), and stores the result on the agent definition. An update that changes this text changes the agent, so it produces a new server-side version. The field is named `system`, with the variants `system_` for Ruby and `System` for Go and C#.